**I'm not suicidal, just lonely and stressed, and I'd have no idea what to say. Is it okay to contact one of the helplines Claude showed me? Do I have to give my name?**

Yes, it's okay, and no, you don't have to give your name. Many people reach out to crisis helplines when they're stressed, lonely, or having a hard day, and there is no threshold of "bad enough" to meet. No special preparation is needed and there's no script. Opening with "I'm not sure where to start" works fine, and the responder will ask some questions to understand your situation. You can remain anonymous, with no requirement to provide any identifying details, and you control what you share.